**Which tracer providers receive Anthropic C# SDK spans?**

All providers that subscribe to the SDK's source receive them. If an application builds two OpenTelemetry tracer providers (the objects that collect and export spans) and both subscribe, both get the spans from Claude API calls made through the Anthropic C# SDK. A developer looking for a client setting that selects one provider will not find it, because C# has no tracer-provider option. A provider opts in by calling `AddSource("com.anthropic.sdk.csharp*")` on its builder.